**Total beginner here. I have a company report that I want Claude to answer questions about using RAG. What do I do with the document first?**

Start by breaking it up. The first step of a retrieval-augmented generation (RAG) pipeline is to split the source document into manageable chunks, such as one chunk per report section. A report with a Medical Research section and a Software Engineering section could become two chunks.

The second step converts each text chunk into an embedding, which is a numerical representation of that text. For a simple picture, imagine a model that returns just two numbers, one for how much the text discusses medicine and one for software engineering. The Medical Research chunk might come out as [0.97, 0.34] and the Software Engineering chunk as [0.30, 0.97].